Most mornings, Aiko opens her calendar five minutes before her first meeting and realizes that she has not prepared for it. She manages events for a museum, and her workaround is a sticky note of upcoming appointments that she rewrites whenever something moves.

For this kind of problem, Claude in Chrome can be used to prepare and plan based on a person's calendar. The matching example in Claude Academy is titled "Prepare and plan from your calendar", and it is listed as a 10-minute use case. Aiko can look it up on the use cases page at academy.claude.com/use-cases, which collects practical examples for research, writing, coding, analysis, and everyday tasks. The calendar example appears under "More ways to use Claude", alongside the other Claude in Chrome use cases.